**Q: Does the Accounting Email Listener in the claude-agent-sdk-demos email-agent have to loop forever? I'd like it to do one pass and quit.**

It can do that. The Python script has two operating modes, and you switch between them by editing the `main()` function in `accounting_email_listener.py`:

```python
# For continuous monitoring (default):
listener.run_continuous(check_interval_minutes=5)

# For single run:
# listener.run_once()
```

Continuous mode is the default and keeps checking Gmail every 5 minutes. Single run mode executes once and exits, which makes it useful for cron jobs (scheduled commands). For a single pass, comment out the `run_continuous` line and uncomment `listener.run_once()`.